`system` and the opening message are the wrong homes for values that differ by session or request when a Claude API application preserves thinking. That covers date and time, the user or account line, working directory, environment, feature flags, model and client version, and instruction files only the developer controls. Models with preserved thinking, such as Claude Fable 5.2 and Sonnet 5.5+, check each `thinking` block against the prompt and messages before it, so regenerated values there cause mismatches. These facts are announced once, in the first user turn or in a `role: "system"` message appended after it.